Ravi's app serves local HTTPS on port 8443, and Claude's view of it opens the wrong address. Three fields in a `.claude/launch.json` configuration entry govern this for previews in the Code tab of the Claude Desktop app. `port` is the number the server listens on and defaults to 3000. `url` is the address the preview opens in place of `http://localhost:<port>`. `autoPort` is a boolean that controls how port conflicts are handled.

```json
{
  "name": "my-app",
  "runtimeExecutable": "npm",
  "runtimeArgs": ["run", "dev"],
  "port": 8443,
  "url": "https://localhost:8443"
}
```

A localhost `url` must be the server's origin alone, without a path or query, and its port must match the entry's `port`. Otherwise it is reported as a configuration error.